# Design Note: Recording Federation Rule Changes from the Claude API

This note describes a small internal tool that updates workload identity federation rules through the Claude API and saves each resulting `FederationRule` object. Such a rule binds an external OIDC identity to Anthropic and mints OAuth access tokens. The tool calls `POST /v1/organizations/federation_rules/{federation_rule_id}` with an `org:admin` OAuth access token, since Admin API keys are not accepted.

**Columns.** The table mirrors the top-level fields of the example 200 response: `id`, `applies_to_all_workspaces`, `archived_at`, `archived_by_actor_id`, `attributes`, `created_at`, `created_by_actor_id`, `description`, `issuer_id`, `issuer_name`, `match`, `name`, `oauth_scope`, `target`, `token_lifetime_seconds`, `type`, `updated_at`, `updated_by_actor_id`, `workspace_id` and `workspace_ids`.

**When and by whom.** Each lifecycle timestamp comes with an actor ID, and the tool displays them together. `created_by_actor_id` accompanies `created_at`, `updated_by_actor_id` accompanies `updated_at`, and `archived_by_actor_id` accompanies `archived_at`. The timestamp parser must accept the forms in the example, such as `2024-10-30T23:58:27.427722Z`.

**Match stored as one value.** In the example, `match` looks like this:

```json
{
  "audience": "audience",
  "claims": {"foo": "string"},
  "condition": "condition",
  "subject_prefix": "subject_prefix"
}
```

Three members are strings, and `claims` maps names to strings. An update replaces the entire `match` object, so the tool keeps it as a single JSON value.

**Workspaces in three columns.** The boolean `applies_to_all_workspaces`, the string `workspace_id` and the string array `workspace_ids` stay separate because they behave differently. When the boolean is true, the rule covers every workspace in the organization, including ones created later. A rule carrying only the legacy `workspace_id` binding skips the service account membership check that the other two forms enforce.